Web search is the third step for gathering company context in my-company-context.md, a reference file of the Common Room plugin in Anthropic's knowledge-work-plugins repository. The step is conditional: Claude is told to use it if Common Room's data on the user's company is sparse or looks stale. The search targets the company's customer case studies, product pages and marketing materials. The file's reasoning is that these fill gaps with fresh positioning context that Common Room firmographics alone don't capture.